**Q: I thought the Anthropic Python SDK only had broad error types like `RateLimitError` and `BillingError`. Is there really nothing more specific?**

There is. The `anthropic.types` module also exports specific error types, including `EnforcedSpendLimitReachedError`, `ContractSpendLimitReachedError`, `RampLimitExceededError`, `InferenceGeoRequiredError`, `OrganizationOnHoldError`, `ClaudeCodeVersionTooOldError`, `CMEKKeyDisabledError`, `SkillNameTakenError`, `SandboxEgressRestrictedError`, `RequestBodyTooLargeAfterDecodingError` and `StorageNotReadyError`.

Each specific type is paired with a type whose name ends in `ErrorDetails`. To form that name, add `Details` to the error's name, so `SkillNameTakenError` goes with `SkillNameTakenErrorDetails`.

```python
from anthropic.types import (
    SkillNameTakenError,
    SkillNameTakenErrorDetails,
    RampLimitExceededError,
    RampLimitExceededErrorDetails,
)
```

The broad categories follow a different naming pattern: their partners end in `ErrorObject`, as in `RateLimitErrorObject`.